"Saves three seconds" is the commit message a developer has drafted for a change to a fitness app's workout-plan writer, which calls the Claude API. The three seconds is a guess, and the project has no eval to show that the plans are as good as before.

He is entitled to ship it. Releasing a latency change without a quality check is the developer's decision, and `/claude-api latency-optimize` makes the diff when asked. Two things need fixing first.

The label "quality not checked" should travel with the diff, the report and the commit message, so that a teammate reading any one of them knows the plans were never tested. The three seconds also comes out, since a number of seconds is quoted as a gain only when it was measured, with the current setup timed beside the change on the same tasks.